A teammate looking for a Claude Cowork plugin that their company distributed can recognize it by its label, which marks it as coming from the company. Plugins published through the organization's private marketplace (its admin-managed catalog of approved plugins) are listed next to the public ones from Anthropic. The place to look for both is the Directory.